Before approving a pull request that connects an Amazon S3 bucket to Claude for a freight-pricing tool, a reviewer leaves a question: could Anthropic's side rewrite the bucket's settings once it has been let in?

It can't. In customer-owned storage for Enterprise Frontier Safeguards (EFS), a beta feature of Claude Platform, Anthropic works through IAM roles in the customer's account. Those roles can't change the bucket policy, the versioning setting, or the lifecycle rules.

This matters for data under `slab/`, where only the lifecycle rules can permanently delete an object version, provided that versioning is on and the policy keeps its `NobodyHardDeletesSlabVersions` statement. Anthropic's roles can't alter those settings. The team has its own limits to respect: change lifecycle rules only by setting `ReviewExpiryDays`, and leave S3 Object Lock off, or the bucket fails **Test setup** and the daily check.